**Q: My scheduled deployment saved without complaint, but every single run is refused. It uses a skill that my teammate built. Self-hosted Claude Managed Agents, created under my own sign-in.**

The teammate's skill is the likely cause. A scheduled deployment created with a person's sign-in runs as that person, with the default access of the `user` role. Being an administrator doesn't raise that: the runs still get `user` access.

When the runs need a subagent, skill, or memory store that belongs to another person, the self-hosted server accepts and saves the deployment, then refuses each run. A successful save is therefore no proof that the runs can reach everything they depend on. Check who owns each subagent, skill, and memory store that the runs use.